**I'm an Admin and just opened the Security page in the Claude Console. There's already a domain listed that I never added. Where did it come from?**

The organization owner's email domain appears on the Domains list automatically, so nobody has to add that one by hand. The list controls which email domains are allowed to use organization discovery, the feature that lets people find and join your Console organization when they sign up with a business email address.

To let people search for the owner's domain, click its toggle under Discoverable. Any additional domain needs to be added with "Add domain," verified, and toggled to Discoverable. Organizations with single sign-on (SSO) enabled can't use discovery.